Running inference only in the US costs 10% more than the standard rate on Claude 4.6 and later models. The 1.1x multiplier covers every token pricing category: cache reads and cache writes as well as input and output tokens. Requests that use global routing, where inference may run in any available geography, stay at the standard price. On the Claude API, the higher rate comes with `inference_geo: "us"`, and the standard rate comes with `inference_geo: "global"`.